Sisense MCP has nine widget and chart tools in its Claude marketplace listing:

```
createWidget
updateWidgetTitle
updateChartType
rebindWidgetQuery
updateWidgetSorting
updateChartTrendForecast
updateWidgetStyle
updateWidgetDataOptions
updateChartMeasureTypes
```

The connector lets users chart query results in a Claude conversation and refine them turn by turn. Despite names containing "create" and "update", it never creates, edits or deletes widgets in Sisense itself.